A whole-repository scan by the Claude Security plugin for Claude Code accounts for the entire repository. Every top-level directory has to be either scanned or explicitly set aside with a reason, such as vendored code, generated code or documentation. That accounting is checked before the search begins rather than taken on trust. The report's Coverage section names whatever was left out and explains why.